**Using a short-lived bearer token with the Claude apps gateway**

Some organizations hand out short-lived tokens where others use long-lived API keys. The Claude apps gateway can present such a token to a `provider: anthropic` upstream in an `Authorization: Bearer` header, in contrast to the `x-api-key` header that `api_key` produces. The token is loaded a single time, when the gateway starts; a new one takes a remounted secret plus a restart. The `auth` field for this form is `oauth_token`, here read from a file:

```yaml
auth:
  oauth_token: ${file:/var/run/secrets/anthropic-oauth-token}
```